"Everyone becomes more full-stack" is a heading in Anthropic's 2026 Agentic Coding Trends Report describing how people use AI to augment their core expertise while expanding into adjacent domains. Security teams analyze unfamiliar code, research teams build frontend visualizations of their data, and non-technical employees debug network issues or perform data analysis. The report says this challenges the long-held assumption that serious development can happen only in an IDE, or that only professional engineers with specialized tools can use code to solve problems.